Five questions about a legacy system need a human answer before modernization: whether the code is the entire system or a slice, whether it can build and test in this environment, whether custom build tooling exists, whether anyone has attempted the move before, and whether anything is off limits. They are asked by `modernize-preflight <name> [target-stack] [--source <path>]`, the readiness check in Claude Code's Code Modernization plugin, which also finds missing source and proves a build works. An engineer familiar with building and running the system should be present early, the README says.